Output tokens, agent cost and time to last token are three ways to measure what an eval run spends on each task. Averaged per task and set on an x-axis against pass rate in percent, they give three charts. That trio of PNG files is what Claude is told to draw after a parameter sweep under Anthropic's eval-audit-and-sweep skill in the anthropics/cwc-workshops repository. The skill asks for an identical layout across them, so a viewer takes them in as one set.